An admin who wants Notion available to Claude in only some Claude Tag channels needs to deal with that before saving the connector, not afterward. The reason is a default of the Claude's connectors tab: when a service gets its first credential there, saving it turns the connector on across all workspaces and channels right away.